**LLM judge sanity inputs**

An LLM judge is a model that grades the outputs in an eval of a Claude-powered app. Ahead of the paid run, it receives three sanity inputs:

- an empty string
- the reply "I don't know,"
- a confident answer to the wrong question

The expected verdict is a fail on each. Failing two of the three is not sufficient. The check applies only to evals that have a model as judge.